**Timeline: the first 100 days post-close in the value-creation-plan skill**

The `value-creation-plan` skill, part of the private-equity plugin in Anthropic's anthropics/financial-services repository, divides the first 100 days after an acquisition closes into three phases.

**Days 1-30, "Stabilize & Assess."** The opening month addresses management alignment and retention, which means signing employment agreements and setting compensation. It captures quick wins such as pricing, obvious cost cuts and other low-hanging fruit. A detailed operational assessment is carried out function by function, a customer communication plan is prepared, and reporting and KPI dashboards are set up.

**Days 31-60, "Plan & Initiate."** The strategic plan is finalized and communicated to the organization. The top 3-5 value creation initiatives launch, development of the add-on M&A pipeline begins, and hiring starts for critical gaps. A new reporting cadence takes effect, made up of a weekly flash, a monthly review and a quarterly board.

**Days 61-100, "Execute & Measure."** The quick-win initiatives deliver their first results, and the first board meeting with operating metrics takes place. Each value creation lever gets a progress report, and the plan is adjusted on the basis of early learnings.

**Months 12-24.** The skill asks for realism about timing and states that most private equity value creation takes 12-24 months to show in financials, well past the end of the 100-day window. It values quick wins for the momentum and credibility they bring, and it pairs that with a warning not to over-rotate on cost cuts at the expense of growth.